**`worktree.bgIsolation: "none"` in Claude Code**

`worktree.bgIsolation: "none"` is a setting added in Claude Code 2.1.143. It lets background sessions edit the working copy directly, without `EnterWorktree`, and is intended for repos where git worktrees are impractical.

```
worktree.bgIsolation: "none"
```

The release also made worktree cleanup safer. When `git worktree remove` fails, cleanup no longer falls back to `rm -rf`, which prevents the loss of gitignored or in-progress files.